# Worked Example: Handling an Expired Zoom Access Token

Suppose a Zoom REST API call fails with HTTP 401. Zoom returns failures as JSON with a numeric `code` and a `message`, and this one reads:

```json
{
  "code": 201,
  "message": "Access token is expired."
}
```

According to `common-errors.md`, the troubleshooting reference in the partner-built Zoom plugin in Anthropic's knowledge-work-plugins repository, Zoom error code `201` with HTTP 401 means the access token has expired. The reference supplies this handler:

```javascript
async function apiCallWithRetry(url, options) {
  try {
    const response = await fetch(url, options);
    
    if (response.status === 401) {
      const error = await response.json();
      
      if (error.code === 201) {
        // Token expired - refresh and retry
        const newToken = await refreshAccessToken();
        options.headers['Authorization'] = `Bearer ${newToken}`;
        return await fetch(url, options);
      }
    }
    
    return response;
  } catch (error) {
    console.error('API call failed:', error);
    throw error;
  }
}
```

The function first tests the HTTP status, then reads the body and tests the Zoom code. When both match, it calls `refreshAccessToken()`, rewrites the `Authorization` header as `Bearer` followed by the new token, and repeats the request a single time.

Reading the status together with the code is useful because the reference's table reuses some codes. Code `200` signals invalid credentials under HTTP 401 but an exceeded rate limit under HTTP 429. Code `300` signals an invalid request under HTTP 400 but a meeting not found under HTTP 404.

Now change the example so that the 401 body holds code `200` and "Invalid credentials." The handler returns that response without retrying. For this missing-or-invalid-token case, the reference advises confirming that `Authorization: Bearer ACCESS_TOKEN` was sent, verifying that the token is a JWT, and making sure the token belongs to the correct account.